**Q: I'm new to this and mostly care about prompts, analytics and pages. Which tools in the AirOps plugin for Claude should I be looking at?**

Six of the plugin's twelve tools fit those interests. For prompts and analytics, the AirOps listing in the Claude marketplace names `list_aeo_prompts`, `get_prompt_answers` and `query_analytics`. For pages, it names `list_pages`, `get_page_details` and `get_page_prompts`. Note that `get_page_prompts` has both pages and prompts in its name, so it is easy to confuse with `get_prompt_answers`, but they are separate tools. AEO analytics is one of the three things the listing says the plugin lets you access, together with your AirOps workspaces and Brand Kits.